A producer at a community radio station has a folder holding a full season of episodes, all needing the same cleanup. Doing them one by one would be tedious, and she worries about applying an untested edit to everything at once.

The Descript plugin for Claude includes batch-edit-recordings, which runs one edit across many recordings. The plugin's Claude marketplace listing gives two examples: cleaning up every episode in a folder, and making vertical versions of a series. It also states the order of work. The edit is tested on the first recording, then run on the rest, and links are reported afterward. For the producer, that means episode one is the trial before the remaining episodes are processed. She describes the cleanup in Claude, since Descript is a video and podcast editor directed from there.